The earlier MCP (Model Context Protocol) handshake and relaxed OAuth sign-in checks remained available in Claude Code after its v1 MCP client was taken out. As of version 2.1.323, dated November 12, 2026, both behaviors were provided by a compatibility mode of the v2 MCP client. The way to select that mode is the value that names the removed generation:

```bash
export MCP_SDK_GENERATION=v1
```